# Worked example: finding `interface{}` with Claude Code's Grep tool

You ask Claude Code where a Go project uses the empty interface. The session has the Grep tool, which searches file contents; on macOS, Linux, and WSL it is absent by default, so assume the session started with `Grep` named in `--allowedTools`.

**Step 1: write the pattern.** Grep is built on ripgrep and follows ripgrep's regex syntax. Braces are metacharacters, so they need escaping:

```text
interface\{\}
```

Should ripgrep reject a pattern, glob, or file type, the tool returns an error containing ripgrep's diagnostic, which gives Claude what it needs to fix the input and retry.

**Step 2: limit the files.** The `glob` parameter scopes by file, for instance `**/*.go` here or `**/*.tsx` elsewhere. The `type` parameter scopes by language, with values such as `py` or `rust`.

**Step 3: pick an output mode.** The default, `files_with_matches`, returns paths with no line content. The `count` mode gives matching lines per file, followed by a total over all matching files. The `content` mode shows each matching line with its file and line number.

**Step 4: page through results.** In `content` mode, an `offset` beyond the last match returns `No entries at this offset` when the pattern does have matches. The remedy is to widen or reset the offset.

**Step 5: span lines if needed.** Patterns stay within one line by default, and `multiline: true` lets them cross line boundaries. When a `multiline` pattern can match a line break, `count` reports matches instead of lines.